**Could someone paste a working Python call that limits a Claude Managed Agents session to a dollar and a quarter, and shows how to confirm it took?**

Pass a `budget` argument to `client.beta.sessions.create` (Managed Agents is in beta). This assumes you already have a Python SDK `client`, an `agent` and an `environment`:

```python
session = client.beta.sessions.create(
    agent=agent.id,
    environment_id=environment.id,
    budget={
        "type": "limit",
        "max_list_cost": {"amount": "125", "currency": "USD"},
    },
)
print(session.id, session.budget.max_list_cost.amount)  # sesn_01... 125
```

The amount is counted in US cents, so `"125"` caps the session at $1.25 of list cost, meaning consumption priced at public list rates. To confirm the cap, read `session.budget.max_list_cost.amount` on the returned session, as the last line does.